**Local transport in Claude Code cross-session messaging**

Cross-session messaging is the Claude Code feature that lets Claude in one of your sessions send a piece of text to Claude in another. When both sessions run on the same machine, the message moves over a per-session socket on macOS and Linux, or over a per-session named pipe on native Windows. Such a local message never passes through Anthropic servers. The feature needs Claude Code v2.1.224 or later on macOS and Linux (Linux inside WSL 2 included) and v2.1.234 or later on native Windows.